**Worked example: running one test file with `/test-file`**

A developer wants Claude Code to run the tests in a single file and interpret the outcome. The command-development skill of the plugin-dev plugin, in the anthropics/claude-plugins-official repository, gives this slash command for the job, saved as `.claude/commands/test-file.md`:

```markdown
---
description: Run tests for specific file
argument-hint: [test-file]
allowed-tools: Bash(npm:*), Bash(jest:*)
---

Run tests for $1:

Test execution: !`npm test $1`

Analyze results:
- Tests passed/failed
- Code coverage
- Performance issues
- Flaky tests

If failures found, suggest fixes based on error messages.
```

The developer types:

```
> /test-file src/utils/helpers.test.ts
```

First, the argument. Positional arguments appear in a command body as `$1`, `$2` and onward, and the `argument-hint` field names them in brackets. Here one argument is named `[test-file]`, so `$1` stands for `src/utils/helpers.test.ts`. A command with two arguments follows the same pattern: the skill's `/deploy staging v1.2.3` example pairs `argument-hint: [environment] [version]` with the line "Deploy to $1 environment using version $2".

Second, the shell call. Bash execution is written inline as an exclamation mark followed by a command in backticks, and the command may contain an argument, as `npm test $1` does. The frontmatter allows Bash for `npm` and for `jest`.

Third, the analysis. Claude is told to look at which tests passed or failed, at code coverage, at performance issues and at flaky tests. The last instruction is conditional: fixes are suggested, based on the error messages, if failures are found.